**Getting Claude API calls from Ruby into a trace: what comes first**

For a Ruby application's very first Claude API request to be traced, OpenTelemetry setup must run ahead of that request. The order is to load the two libraries, `anthropic` and `opentelemetry/sdk`, then register a tracer provider (the component through which spans, or timed records of operations, are created), and only then make calls through the Anthropic Ruby SDK.

```ruby
require "anthropic"
require "opentelemetry/sdk"

OpenTelemetry::SDK.configure do |config|
  config.add_span_processor(
    OpenTelemetry::SDK::Trace::Export::SimpleSpanProcessor.new(
      OpenTelemetry::SDK::Trace::Export::ConsoleSpanExporter.new
    )
  )
end

client = Anthropic::Client.new
```